**Reading a flagged-message case with a gcloud access token**

An organization that uses Claude through a Google Cloud project can read a case of messages that Anthropic flagged for its review by sending a `gcloud` access token as the bearer credential. The path places `/v1/compliance/review/cases/$CASE_ID` after `claudeOrganization/invoke`, with `$CASE_ID` set to an `rvc_...` ID:

```bash
curl https://claude.googleapis.com/v1/projects/$ANTHROPIC_GOOGLE_CLOUD_PROJECT/locations/global/claudeOrganization/invoke/v1/compliance/review/cases/$CASE_ID \
    -H 'anthropic-version: 2026-10-21' \
    -H "Authorization: Bearer $(gcloud auth application-default print-access-token)"
```

That command is how the beta Get Review Case endpoint is invoked on Google Cloud (Anthropic managed).